A platform engineer at a manufacturing firm is asked to draw up what an agent deployment would place on the company's own machines. In meetings, one colleague says "run it ourselves" meaning only the place where commands execute, and another means everything.

Claude Managed Agents (beta) has a distinct option for each meaning:

- **Self-hosted execution:** the sandboxes, where the agent runs commands and code, sit on infrastructure you control. You choose this by configuring an environment (the setting for where sessions run) with a self-hosted sandbox.
- **Self-hosted service:** the whole Managed Agents service runs on your own infrastructure. This option is named self-hosted Claude Managed Agents.

The first colleague is describing a self-hosted sandbox, and the second is describing self-hosted Claude Managed Agents. The engineer's plan should name which of the two the team intends.